A career counselor at a community college works with many students who are the first in their families to attend. Their resumes are thin even when their skills are strong, and she is looking for a hiring route that works with both schools and established employers.

Skillfully, which runs Claude-powered job simulations, partners on both sides. Employers such as Ernst & Young and Athena work with it to transform their hiring practices. On the talent side, it partners with CUNY, America Needs You and American Student Assistance to open doors for historically underrepresented talent, with particular benefit for job-seekers like first-generation college students. CEO Brett Waikart said CUNY and America Needs You are "preparing some of the most talented, skilled, aspiring workers in the country."